**Q: We want Claude Tag doing code work. I figured I'd make it a GitHub user and paste in a token like our other tools. Is that how it goes?**

GitHub is the exception to that pattern. Claude Tag reaches GitHub through the Claude GitHub App, and only an owner of your GitHub organization can install it. Link your GitHub organization to install the app, then grant the repositories Claude should work in.

If your organization hasn't installed the app yet, Claude Tag setup offers a **Connect GitHub** step right after you pair your Slack workspace. You can click **Skip** there and connect GitHub later. Connecting it is recommended when your team will give Claude code work.